Retiring a range from a Claude IP allowlist means sending back everything except that range, along with the version obtained when the list was read. For a list holding `198.51.100.0/24` and `203.0.113.0/24`, this body drops the second:

```json
{
  "ip_ranges": ["198.51.100.0/24"],
  "ip_ranges_version": "09b7842f4c2732d8848f1d4c2fa72b037903aaa8568c48d3db55a3c7bed395a8"
}
```

An accidental omission has the same effect and can cut off users and other systems in one request. Both fields are mandatory for the beta Admin API endpoint that does this full replacement, `POST /v1/organizations/ip_allowlist`.